A small logistics firm has one IT generalist, Dana, who configured Claude for Excel with the LLM gateway's address and token in the manifest URL. She isn't ready to build a separate configuration service, but she wants the token to stop reaching request logs.

The Claude for M365 add-ins read `gateway_token` from the URL fragment, the part after `#`, which stays in the browser. The other parameters remain in the query string:

```text
before: https://pivot.claude.ai/?gateway_url=https://ai-gateway.example.com/v1&amp;gateway_token=sk-gw-xxxxx&amp;m=excel3p-1.0.0.1
after:  https://pivot.claude.ai/?gateway_url=https://ai-gateway.example.com/v1&amp;m=excel3p-1.0.0.1#gateway_token=sk-gw-xxxxx
```

Dana makes this edit in two places, `SourceLocation` and the `Taskpane.Url` resource, and keeps each `&` written as `&amp;` in the XML. She then raises the number in `<Version>` before redeploying. From October 19, 2026, the add-in ignores `gateway_token` in the query string. A bootstrap endpoint or Entra ID sign-in remains the preferred setup, because neither puts a credential in any URL.